**Can I see input and output token limits separately in Claude API responses?**

*I need to know whether our long prompts or our long generations are the bottleneck.*

Each direction has its own set of three response headers:

```
anthropic-ratelimit-input-tokens-limit
anthropic-ratelimit-input-tokens-remaining
anthropic-ratelimit-input-tokens-reset
anthropic-ratelimit-output-tokens-limit
anthropic-ratelimit-output-tokens-remaining
anthropic-ratelimit-output-tokens-reset
```

The `-limit` header gives the maximum number of input or output tokens allowed within any rate limit period. The `-remaining` header reports how many of those tokens are left before you are rate limited, rounded to the nearest thousand. The `-reset` header holds the time, in RFC 3339 format, when that limit is fully replenished. Log both sets and compare each remaining value with its limit to find out which side is running low.